Before creating any key for Claude Platform, ask two things. First, is a key needed at all? Methods that use no key exist, and keys are best suited to tools that require one and to servers lacking an identity provider. Second, what is the task? Managing an organization calls for an Admin API key. Sending requests to Claude calls for the other kind, a secret made in the Claude Console and attached to every request, known as the Developer API key.